A podcast show-notes generator needs an async function that returns only once Claude's streamed reply is done. Its author built the waiting by hand: a `new Promise()` whose resolve and reject calls sit inside `.on()` event listeners. Each review turns up another ending, such as an error or a cancelled job, that the wrapper has to account for.

In the Anthropic TypeScript SDK this wrapper should not be written. `finalMessage()` handles all completion, error and abort states internally, and it returns the complete `Anthropic.Message`.

```typescript
const stream = client.messages.stream({
  model: "claude-opus-5-6",
  max_tokens: 64000,
  messages: [{ role: "user", content: "Write show notes for this episode" }],
});

stream.on("text", (delta) => process.stdout.write(delta));

const message = await stream.finalMessage();
```

The `.on("text", ...)` listener stays, with the single job of displaying progress. Waiting for the Claude API stream to end belongs to the awaited `finalMessage()` call.